Self-paced `/loop` wakeups, which Claude schedules, keep a non-interactive Claude Code run (`claude -p`) open when it uses the default `--input-format text`. Claude Code waits for each wakeup, and wakeups continue until the loop ends, even past the default 10-minute cap on background work. To cap other background work while a wakeup is pending, set the `CLAUDE_CODE_PRINT_BG_WAIT_CEILING_MS` environment variable explicitly, for example to `600000` for 10 minutes.